A travel agency's developer is chasing two symptoms. Claude can't use a credential for the hotel booking service, and her script can't edit that credential either, although its type and settings look ordinary.

One cause can explain both. In the Claude Tag API, which is in beta and open to Claude Enterprise organizations only, credentials live in a Bundle. A credential is read-only when Claude can't use it because it's waiting for approval or isn't enabled in claude.ai. Its `read_only` field is then `true`, and updates and deletes return `400` with `credential_read_only`.

She can confirm the flag with `GET /v1/organizations/claude_tag/bundles/{bundle_id}/credentials/{credential_id}`. The next step is in claude.ai, where she checks whether the credential is awaiting approval or isn't enabled. Read-only credentials are changed and deleted there.